`UpdateWorkspace` lets a Claude Platform on AWS role attach an already-registered encryption key to its own workspace, even when the role's IAM policy allows `aws-external-anthropic:*` on just that one workspace ARN. This holds although the ARN constraint filters out the encryption key actions themselves. Such a role has a similar ability with telemetry destinations: given a destination's ID, it can add its own workspace to the destination or remove the workspace from it.